An engineering manager's assistant traffic is mostly one kind of job, and she wants to know whether the headline numbers in the Claude Cookbooks latency notebook apply to her mix.

They need adjusting. The notebook's blended figures come from the `desk_agent` auto claims eval and weight its three jobs (letters, quotes and pre-screens) a third each, with the levels inside a job weighted equally. She should re-weight the per-job results for her own traffic.

A task's `level` field grades how much work it takes. Letters run A1 to A2: first a payment or full denial, then a partial denial or total loss. Quotes run B0 to B8 according to how many of the policy manual's rules apply. Pre-screens run C0 to C4 according to how many flagged prior claims the repair shop has in the ledger.